`fdrl_...` and `svac_...` are the ID formats of the federation rule and the service account in Workload Identity Federation for the Claude API. Note both when the Claude Console's Connect workload wizard creates them, because your workload passes them in every token-exchange request, the call that swaps an identity provider's JWT for an Anthropic token. Your organization ID accompanies them each time. A workspace ID joins the request when the rule covers more than one workspace.